`xcode-select -p` reports which Xcode install is currently selected on your Mac, and that is the install the iOS Simulator pane in Claude Code Desktop uses when you have more than one. The pane is a public beta feature on macOS that shows your app running in Apple's iOS Simulator.

```bash
xcode-select -p
```

The command prints the Developer folder of the selected install, such as `/Applications/Xcode-26.4.app/Contents/Developer`.